**Model IDs are identical across both Google Cloud offerings, right? I was going to keep `claude-haiku-4-5-20251001` after migrating to Google managed.**

That ID has to change. When you move from Claude Models on Google Cloud (Anthropic managed) to Claude Models on Google Cloud (Google managed), models earlier than Claude 4.6 use `@` where the hyphen before the snapshot date used to be. For Claude Haiku 4.5:

```text
Anthropic managed: claude-haiku-4-5-20251001
Google managed:    claude-haiku-4-5@20251001
```

Only that one hyphen is replaced, and the others in the name stay put. IDs such as `claude-sonnet-4-6` for Claude Sonnet 4.6 and `claude-opus-5-6` for Claude Opus 5.6 carry no snapshot date on the Google managed offering.